**Q: Aren't Auto mode and "Skip all approvals" in Cowork the same thing? Why two fields?**

They are different modes, and the Compliance API endpoint `GET /v1/compliance/organizations/{organization_id}/settings` reports each one separately.

`cowork_act_without_asking_mode_enabled` is the admin setting "Allow 'Skip all approvals' mode". It reports whether members can let Claude act without asking for approval in Cowork. In unified Chat and Cowork, it applies to scheduled tasks and the built-in browser.

`cowork_auto_mode_enabled` is the admin setting "Allow Auto mode". It reports whether members can let Claude approve its own actions after a safety check, and it applies to Cowork and to unified Chat and Cowork.